`research_plan` holds the steps of a Westlaw Deep Research run, and the `cocounsel-legal:deep-research` skill in the CoCounsel Legal plugin specifies how Claude should display it while polling. Claude is told to render it as a markdown unordered list, with one item per line and each line prefixed with '- ', so that the steps display with clear visual separation. A blank line goes before the list and another after it so that it renders cleanly. With placeholders standing in for the steps, the layout is:

```markdown

- <plan step>
- <plan step>

```